# Worked example: giving a channel two repositories in Claude Tag

Priya holds the Owner role in her company's Claude organization. GitHub was linked for the organization earlier. That link is made once, and what remains is choosing which repositories Claude can use in each workspace and channel. Her goal is to let Claude work on `checkout-service` and `checkout-web` in the `#checkout` channel.

1. She opens **Organization settings > Claude Tag**. Under **Claude's access**, she selects the **Claude's connectors** tab and opens **GitHub**.
2. Under **Assign access** she sees a **Slack** row, which would apply to every workspace and channel. She wants one channel only, and `#checkout` isn't listed, so she clicks **Add place**, chooses the channel under **Where**, and clicks **Add**.
3. In the new row's **Access** column she clicks **Select access** and selects the two repositories. Had a bundle already held them, she could have selected it under **Bundles** in the same picker.
4. The picker also offers **Every repository in** the company's GitHub account. That option includes repositories created in the account later and must be confirmed with **Connect all**. She wants just these two, so she leaves it unselected.
5. She clicks **Save changes**.

Later, an engineer in `#checkout` asks Claude to fix a bug in `checkout-service`, and Claude opens a pull request. On GitHub its author is Claude, because Claude Tag acts through its own identity, the Claude GitHub App, rather than as a person. If Priya wants to change the selection, she clicks the repositories already shown in the **Access** column.